**TypeScript says `compactionControl` is an unknown property on `toolRunner`. Are the typings broken? I'm passing this:**

```typescript
compactionControl: { enabled: true, contextTokenThreshold: 100_000 }
```

The typings are correct. In the Claude TypeScript SDK for API version `2026-10-21` (`@anthropic-ai/sdk` v1), the tool runner has no `compactionControl` option, so its parameters type doesn't list it and the compiler flags it. The module `@anthropic-ai/sdk/lib/tools/CompactionControl` was deleted as well, so remove any import from it.

This option controlled client-side compaction, in which the SDK summarized the conversation through an extra request. It was already nonfunctional as of v0.129.0, when supplying it caused an `AnthropicError` to be thrown. Delete it and configure server-side compaction through `betas: ["compact-2026-01-12"]` and `context_management`.